After correcting records for two tokens, a treasury analyst at a mining company wants their gains and losses worked out again, without redoing every other holding.

The tres-cost-basis skill in the TRES Finance plugin for Claude Code uses this mutation, which starts or restarts the cost basis calculation and returns `success`:

```graphql
mutation TriggerCostBasis($assetClassIds: [Int]) {
  triggerCostBasis(assetClassIds: $assetClassIds) {
    success
  }
}
```

The argument sets the scope. An array of asset class IDs, e.g. `[42, 88]`, recalculates only those assets. Passing `assetClassIds: null`, or omitting it, recalculates everything.

One prerequisite applies. A cost basis strategy, such as FIFO or LIFO, must be defined before the calculation is triggered. The skill has Claude check this first, and if none is set, the analyst must choose one.